**The `docker run` command in a per-session spawn script**

`exec docker run --rm` is the last command of a spawn script that starts one SDK worker container per self-hosted Claude Managed Agents session:

```bash
exec docker run --rm \
  -e ANTHROPIC_SESSION_ID -e ANTHROPIC_WORK_ID -e ANTHROPIC_ENVIRONMENT_ID \
  -e ANTHROPIC_BASE_URL -e ANTHROPIC_WORK_SECRET \
  my-sdk-worker-image
```

Five variables are forwarded: the session, work and environment IDs, the base URL, and the per-session secret. The script must have exported `ANTHROPIC_WORK_SECRET` beforehand, since `ant beta:worker poll --on-work` doesn't set it. `ANTHROPIC_ENVIRONMENT_KEY` is deliberately absent because it opens every session in the environment.